A freelance C++ developer, Lena, is adding a bot to a recruiting firm's workflow. It will join interviews hosted on other companies' accounts, and she has to decide which credential to pass when it joins.

Beginning March 2, 2026, Zoom Meeting SDK apps joining meetings outside their account must be authorized, according to the Windows reference in the partner-built Zoom plugin. That reference gives three options:

- **App Privilege Token (OBF)**, `app_privilege_token`, recommended for bots.
- **ZAK token**, short for Zoom Access Key, `userZAK`.
- **On Behalf Token**, `onBehalfToken`, for specific use cases.

Lena's app is a bot, so she takes the recommended App Privilege Token. The field sits in `JoinParam`, and the reference shows it being set this way in its advice on raw recording permission:

```cpp
params.app_privilege_token = recording_token.c_str();
```